**Bypass permissions mode means Claude Code never prompts, right?**

That isn't accurate for Claude Code 2.1.326. The release changed some tool calls in bypass permissions mode so that they ask for approval, and where there is no one to ask, they are denied. The PowerShell tool was changed along the same lines: it asks about some more commands even in bypass permissions mode, and it refuses some of them. Also refused are some PowerShell commands that define a function with the same name as a built-in command. The point of that refusal is to let Claude rename the function. Expect occasional prompts or denials in this mode.